Anthropic's practice-area legal plugins for Claude are a set of 12 packages of the tasks that lawyers run most often, each built around a specific legal role. They can be downloaded from the Legal Marketplace. The 12 are Commercial Legal, Corporate Legal, Employment Legal, Privacy Legal, Product Legal, Regulatory Legal, AI Governance Legal, IP Legal, Litigation Legal, Law Student, Legal Clinic, and Legal Builder Hub.